Lena runs hours-long code migration sessions through an app built on the TypeScript Agent SDK. She wants the session timeline to show a divider wherever the conversation was compacted, and to say whether that was requested or happened automatically.

`SDKCompactBoundaryMessage` marks exactly that point. It is a message with `type: "system"` and `subtype: "compact_boundary"` that indicates a conversation compaction boundary. Its `compact_metadata` object has two fields: `trigger`, which is either `"manual"` or `"auto"`, and `pre_tokens`, a number. The message also includes `uuid` and `session_id`.

```typescript
import { query } from "@anthropic-ai/claude-agent-sdk";

for await (const message of query({
  prompt: "Continue migrating the billing module",
  options: {},
})) {
  if (message.type === "system" && message.subtype === "compact_boundary") {
    const { trigger, pre_tokens } = message.compact_metadata;
    console.log(`Compacted (${trigger}), pre_tokens: ${pre_tokens}`);
  }
}
```